Suppose the last tool that called sensitive Claude Admin API endpoints with an API key now sends an access token, and no automated job still manages admins with a key. The organization then has no remaining use for the exception that permits API keys to change access, protections, or data location. At that point, go to the Claude Console Security page and switch off **Allow API keys to perform sensitive actions**.